**UTF-8 output for Windows status line scripts in Claude Desktop on 3P**

UTF-8 is the encoding a Windows status line script must print for Claude Desktop on third-party (3P); otherwise characters outside ASCII can show as "�" or "?" in the line above the message box. In a `.ps1` script, set UTF-8 output in the first statement and save the file as UTF-8 with BOM:

```powershell
[Console]::OutputEncoding = New-Object Text.UTF8Encoding $false
```

In a `.cmd` or `.bat` script, put `chcp 65001 >nul` right after `@echo off`, and save the file as UTF-8 without BOM:

```bat
@echo off
chcp 65001 >nul
```